The modelcontextprotocol organization on GitHub hosts the repository of every official Model Context Protocol (MCP) SDK, the libraries for building MCP servers and clients. Each repository is named after its language with `-sdk` appended: `typescript-sdk`, `python-sdk`, `csharp-sdk`, `go-sdk`, `rust-sdk`, `ruby-sdk`, `swift-sdk`, `java-sdk`, `php-sdk` and `kotlin-sdk`. The Python SDK, for example, lives at this address:

```
https://github.com/modelcontextprotocol/python-sdk
```